**Q: Which variable has to be set for Claude Code to apply the "off by default" telemetry behavior on each cloud provider?**

Each provider has its own environment variable, and it must be `1`:

| Provider | Variable |
| - | - |
| Google Cloud's Agent Platform | `CLAUDE_CODE_USE_VERTEX` |
| Amazon Bedrock | `CLAUDE_CODE_USE_BEDROCK` |
| Microsoft Foundry | `CLAUDE_CODE_USE_FOUNDRY` |
| Claude Platform on AWS | `CLAUDE_CODE_USE_ANTHROPIC_AWS` |

With the matching variable set to `1`, Claude Code leaves usage metrics, error reports and `/feedback` reports off by default. For Microsoft Foundry, for example:

```bash
export CLAUDE_CODE_USE_FOUNDRY=1
```

The two AWS options use different variables, so check which one you are on. Session quality surveys and the WebFetch domain safety check stay on by default regardless.